**Closing a V2 session now and continuing it later**

To stop a conversation and return to it afterward on TypeScript Agent SDK 0.2.x, a program has to capture the session ID while reading the response and keep it after closing. That means creating the session, sending a message, saving `msg.session_id` from the streamed messages, and then closing. The saved value is the first argument of `unstable_v2_resumeSession`.

```typescript
const session = unstable_v2_createSession({ model: "claude-opus-4-7" });
await session.send("Remember this number: 42");
let sessionId: string | undefined;
for await (const msg of session.stream()) sessionId = msg.session_id;
session.close();

const resumedSession = unstable_v2_resumeSession(sessionId!, {
  model: "claude-opus-4-7"
});
```

This sequence is the V2 session API's resume pattern, and its functions are gone as of 0.3.142.